**Q: Headline numbers for AIG Lexington in the Anthropic case study?**

Anthropic's case study "Reinventing commercial underwriting" gives three results for AIG Lexington's Middle Market Property business, which it describes as a large and fast-growing area of AIG. All three are as of March 31, 2026:

- Quoted submissions rose 30%.
- Time-to-quote fell 55%.
- Submissions bound rose 40%.

These figures belong to that one business within the insurer AIG and are not company-wide totals. The case study presents them among the results of AIG's work with Anthropic on Claude.